**Clinical Documentation Improvement and Audit with the ICD-10 Connector in Claude**

The ICD-10 connector gives Claude access to the 2026 edition of two code sets used in the United States healthcare system: ICD-10-CM for diagnoses and ICD-10-PCS for inpatient procedures. One of its use cases is Clinical Documentation Improvement and Audit. In this scenario, Clinical Documentation Improvement (CDI) specialists and auditors review two things: how specific the documentation is, and whether the assigned codes are appropriate.

Specificity matters because of how the codes are organized. Shorter codes such as "E11" or "E11.3" are category headers. They group related codes and are not valid for billing, since only fully specified codes with maximum detail are HIPAA-compliant.

**Reviewing a hierarchy.** A code hierarchy is the family tree of codes under a category, with its parent-child relationships. A reviewer who wants to check that the most specific diagnosis code is in use can ask Claude to lay out that tree:

"Show me the hierarchy of breast cancer diagnosis codes to identify if we're using the most specific code"

**Separating severity levels.** The same reviewers may need to know which diagnosis codes tell one severity level of a complication from another. For diabetes with retinopathy, the question can be put like this:

"Search for diabetes codes with retinopathy complications - which codes distinguish between severity levels?"

Both prompts concern diagnoses, so both draw on ICD-10-CM, whose codes run from 3 to 7 alphanumeric characters. The FY 2026 release became effective October 1, 2025, for patient encounters and discharges through September 30, 2026.